The idle upload of an SDK worker (`EnvironmentWorker`) is a one-way operation in self-hosted Claude Managed Agents sandboxes (beta). As soon as the session goes idle, changed memory files are sent to the store, while nothing is downloaded and nothing is deleted. If no tool calls follow, no other syncing happens before the final sync at the end of the session or at the idle limit. Propagation between sessions has no fixed delay: another running session sees a change only after both sessions have synced.